NVIDIA is an investor in Anthropic, as Anthropic disclosed in its Claude changelog entry of Sep 28, 2026. The entry was titled "Claude Managed Agents now works with NVIDIA OpenShell" and announced that NVIDIA OpenShell can serve as the runtime for self-hosted sandboxes in Claude Managed Agents, in public beta. The disclosure appears as the entry's last line.